**How an Okta identity becomes Claude API access**

Workload Identity Federation (WIF) lets a workload reach the Claude API by presenting an identity token from an external provider. Okta can be that provider. It issues OIDC access tokens to a *service application* through the OAuth 2.0 `client_credentials` grant. The exchange has three stages: the workload authenticates to Okta, Okta returns a signed JSON Web Token (JWT), and the workload trades that JWT with Anthropic for a short-lived access token.

Two claims in the JWT identify the caller. For a service app using `client_credentials`, `sub` holds the application's Client ID and `iss` holds the issuer URL of the authorization server that minted the token. An Anthropic federation rule, the resource that matches incoming tokens and targets a service account, can therefore select one Okta app by placing its Client ID in `match.subject_prefix`.

Issuer URLs follow one pattern:

```
https://<your-domain>.okta.com/oauth2/<auth-server-id>
```

With Okta's built-in default server, the path is `/oauth2/default`.

The server must be a *custom authorization server*, and the `default` server belongs to that category. Okta also has an org authorization server, recognizable by its token endpoint `/oauth2/v1/token`, which has no authorization server ID in the path. Okta publishes no signing keys for tokens issued directly by the org server, so external parties cannot validate them, and they do not work for federation with the Claude API.